**Exactly one active tab**

Neither zero nor two active tabs is acceptable while a browser has tabs open. The state report from a driver in the SDK browser toolset (beta, Python and TypeScript) needs exactly one active tab as long as any tab exists. Being active doesn't make a tab the target of every action, though. If a tab other than the active one is named in a call, the driver's member has to work on the named tab, which the call identifies by `tab_id`.